An agent has run through many tool calls and its history should shrink to a short recap. If the conversation lives on a message thread (the Claude Messages API beta, header `message-threads-2026-08-12`, that stores conversations server-side), the old turns can't be overwritten, because a thread only accepts additions. The application produces the recap itself, leaves the old thread behind, and sends the recap as a normal message together with `system` and `tools`. That request begins a new thread, so its `thread` field has the type `create`.